**Single tool, single turn on the Claude API**

"Single tool, single turn" describes the smallest tool-using program possible on the Claude API. Its parts are one tool, one user message, one tool call and one result. With the Anthropic Python SDK, the exchange needs two `client.messages.create` requests. Claude answers the first request with the tool call. The second request is a follow-up that delivers the tool's result to Claude.